The software updates terms in Anthropic's Consumer Terms of Service were clarified in the revision effective April 15, 2024. Among other points, the clarified terms said that Anthropic may offer automatic updates to its software. Anthropic's stated reason was to ensure that users have access to the latest version. The wording was "may offer", which allows for automatic updates without promising them.